Understanding what is happening in a business, getting answers from its financial data and acting on them can mean switching among several tools. One plugin in the Claude marketplace claims on its listing to let users do all three without that switching, by bringing reporting, SaaS (software as a service) metrics, subscriptions, banking and accounting into Claude. That plugin is QuickStart, which is listed under the description "AI-powered accounting".